A bookshop owner tends to write long, chatty captions and designs his graphics in Canva. Before Claude queues anything in HubSpot, he wants to know how much text fits and how the pictures get attached.

Both limits appear in the HubSpot staging reference of the canva-creator skill, part of Anthropic's small-business plugin. The caption goes in `content.body` and can be at most 2,000 characters long. Images are attached by link in `attachments[].url`, and that link must be a public URL. A Canva export URL works, such as the link to an exported PNG:

```
"content": {
  "body": "<approved caption text>"
},
"attachments": [
  {
    "url": "<canva_export_png_url>"
  }
]
```

For the bookshop, any caption over 2,000 characters needs trimming, while the Canva designs can be attached through their export links.